A developer remembers a number from an earlier project for linking people to companies and wonders whether to reuse it for the reverse link. The HubSpot plugin's API reference in anthropics/claude-tag-plugins gives reasons not to trust that memory.

HubSpot identifies each kind of link between records with an association type ID, and the built-in IDs are directional: `contact_to_company` is not the same as `company_to_contact`. A number that is right for one direction is wrong for the other.

When in doubt, the reference advises discovering the IDs live:

```
GET /crm/v4/associations/{from}/{to}/labels
```

It gives two grounds. A stale or misremembered ID silently links the wrong records, so nothing alerts the developer to the mistake. An account may also define custom labels that the reference's list of common built-in pairs does not include.